A backend engineer wants his script to work in two steps: first the agent studies the login code with read-only tools, then it rewrites that code. His workaround is pasting the first answer into the second prompt.

With the TypeScript Claude Agent SDK, he can make two separate `query()` calls. The first creates a new session, meaning a conversation history saved to disk. The second sets `continue: true`, which resumes the most recent session in the current directory with full context from the first call.

```typescript
import { query } from "@anthropic-ai/claude-agent-sdk";

try {
  for await (const message of query({
    prompt: "Analyze the auth module",
    options: { allowedTools: ["Read", "Glob", "Grep"] }
  })) {
    if (message.type === "result" && message.subtype === "success") {
      console.log(message.result);
    }
  }
} catch (error) {
  console.error(`Session ended with an error: ${error}`);
}

for await (const message of query({
  prompt: "Now refactor it to use JWT",
  options: {
    continue: true,
    allowedTools: ["Read", "Edit", "Write", "Glob", "Grep"]
  }
})) {
  if (message.type === "result" && message.subtype === "success") {
    console.log(message.result);
  }
}
```

The `catch` is there because a single-shot `query()` throws after yielding an error result.